`drawing_revision_priced_to`, a required header field of the claude-for-manufacturing geometry estimate, names the drawing revision that every feature in the estimate was read from. It can be null only where no drawing exists. That happens on path A (text specifications), where the estimate then supports a ROM, a rough order of magnitude, only, and on path C1 (a STEP or other 3D file), where each feature's `source_ref` names the STEP file instead.